A math-workbook generator spins up a new helper for every exercise set and feeds it the same style rules and curriculum again. Each batch then stalls until the slowest helper finishes. The developer had used helpers sparingly with an older model and wonders what should change on Claude Fable 5.

These helpers are subagents, agents that a main agent dispatches to handle subtasks. Claude Fable 5 dispatches parallel subagents more readily than prior models, so use them frequently. Give explicit guidance on when delegation is appropriate, for example "Delegate independent subtasks to subagents and keep working while they run."

Keep the subagents long-lived as well, with their context preserved from one subtask to the next. A fractions subagent that already holds the style rules can take the next fractions set. Long-lived subagents save time and cost through cache reads, and they avoid bottlenecking on the slowest subagent.